"Is 0.3 seconds a real gain or just luck?" asks the developer of a podcast show-notes generator built on the Claude API. He has been guessing at a threshold because he has no idea how much his timings wobble when nothing changes.

A measured latency search, which weighs many latency changes on an eval, answers this with its opening step, the baseline run. That run contains no candidate change. It is the current setup alone, run twice side by side over the same tasks. Since both runs use an identical setup, the gap between them is the noise, and it is read in two units: seconds and quality.

With those two noise figures known, he can write his decision rules with real numbers filled in, and he does so before any faster configuration is compared.